**Can I let each team set up its own telemetry export?**

We run several workspaces on Claude Platform on AWS, and I'd love to stop being the bottleneck. I figured I'd give every team lead permission to create and edit telemetry destinations, since they'd only see their own data anyway.

That assumption doesn't hold. A telemetry destination on Claude Platform on AWS can export telemetry from every workspace in the organization, across every region. Permission to create or update one is therefore not confined to a team's own workspace.

The two IAM actions to guard are `CreateAccountTelemetryDestination` and `UpdateAccountTelemetryDestination`, both in the `aws-external-anthropic` namespace. Give them only to principals you trust with the whole organization's telemetry. A workspace ARN won't narrow the grant, because both actions are account-scoped and take `Resource: "*"`.